**Is the `resource_arn` on a Bedrock Managed Agents session the IAM role it runs under?**

No. In a response from the beta List Sessions endpoint for Amazon Bedrock (`GET /anthropic/v1/sessions`), `resource_arn` is the ARN of the session itself and does not refer to an IAM role. The value never changes, and it is a string of at most 512 characters. Not every session has one: the field is null for a session that was created without an ARN, so code that reads it has to handle this case:

```json
"resource_arn": null
```

The session's `id`, which starts with `sesn_`, is a separate field and is always a string.